**My Python SDK client seems to ignore my federation settings in a Linked billing setup. What did I miss?**

I configured federation for our operator service account and build the client like this, in the same shell I used for cURL tests:

```python
client = anthropic.Anthropic()
```

**Answer:** Look for leftover credentials in that shell. `ANTHROPIC_AUTH_TOKEN` and `ANTHROPIC_API_KEY` each take priority over federation, so either one being set is enough to override it. Clear both wherever SDK or CLI code should authenticate as the operator service account, your own account that sends customer-billed requests in Linked billing (beta on the Claude API):

```bash
unset ANTHROPIC_AUTH_TOKEN ANTHROPIC_API_KEY
```

`ANTHROPIC_AUTH_TOKEN` belongs only where your cURL requests run, so keep those in a separate environment.